**We model Claude's structured output as a `BookList` class in our Java service. If we switch that endpoint to streaming, is there a typed result at the end?**

Yes. `MessageAccumulator`, the Anthropic Java SDK helper that builds the final message from stream events, accepts a class in its `message(...)` method. Passing your output class gives you the typed message:

```java
MessageAccumulator accumulator = MessageAccumulator.create();
try (StreamResponse<RawMessageStreamEvent> streamResponse = client.messages().createStreaming(params)) {
    streamResponse.stream().forEach(accumulator::accumulate);
}
var typedMessage = accumulator.message(BookList.class);
```

Here `params` is your structured output request and `BookList` is your own class. The difference from ordinary streaming is the final call: `accumulator.message()` with no argument returns a plain `Message`, while `accumulator.message(BookList.class)` returns the typed one. Make that call after streaming, once the events have all been accumulated.